Twenty, ten, five, and four minutes are the default timeouts on a self-hosted Claude Managed Agents server, and each guards something different. A model call gets twenty minutes in all under `limits.model_call_timeout`. A client's event stream can sit without an event for ten minutes under `limits.event_stream_idle_timeout`. A model call's response can stay silent for five minutes under `limits.stream_idle_timeout`, and one MCP tool call can run for four minutes under `limits.mcp_call_timeout`.